**Briefing: what changes when the agent leaves `kind`**

The Kubernetes tier of the Claude Agent SDK hosting cookbook (anthropics/claude-cookbooks) runs each agent session in a separate pod behind a gateway. Locally, `kind-quickstart.sh` does the setup. On a team's own cluster the operator performs four steps: build and push the `agent`, `gateway` and `egress-proxy` images, run `./generate-certs.sh` to produce TLS certs for the egress proxy, create the `claude-agent` namespace along with its secrets and config, and apply every `manifests/*.yaml` file through `sed "s|REGISTRY_URL|$REG|g" "$f" | kubectl apply -f -`, where `$REG` is the registry and `$f` is the manifest.

Three matters then depend on the environment.

**Registry access.** Cluster nodes must be able to pull from `$REG`. They can get credentials through `imagePullSecrets` or IRSA/Workload Identity, or the registry can be public.

**NetworkPolicy enforcement.** The egress lockdown, which confines agent pods to the egress proxy, works only where the CNI (the cluster's network plugin) enforces `NetworkPolicy`. The cookbook lists Cilium, Calico, GKE Dataplane V2, and EKS with the VPC CNI policy add-on. Where the CNI ignores the policy, agent pods can reach the internet. Kind's own default, kindnet, does not enforce it, which is why the quickstart script installs Calico. According to the cookbook, GKE, EKS, AKS and any Calico/Cilium cluster have enforcement on by default, and its lockdown check works on them without modification.

**TLS and authentication.** The `GATEWAY_TENANTS` token map is static and only stands in for real credentials. An identity provider (IdP) or API gateway belongs in front of the gateway before it is exposed publicly.